One helper method builds every reply in a furniture retailer's Ruby order desk, and it always writes the same ID key. Approvals and tool outputs are treated as one kind of message, which is the mistake.

Claude Managed Agents (beta namespace in the Ruby SDK) defines two reply events with different fields. `user.tool_confirmation` decides a paused tool call: `tool_use_id` names the paused tool-use event, and `result` holds the decision. `user.custom_tool_result` returns what an application-run tool produced: `custom_tool_use_id` names the `agent.custom_tool_use` event, and `content` holds the output.

```ruby
{type: "user.tool_confirmation", tool_use_id: event.id, result: "deny"}

{type: "user.custom_tool_result", custom_tool_use_id: event.id,
 content: [{type: "text", text: "Order ships Monday."}]}
```

Both hashes travel in the `events:` array of `client.beta.sessions.events.send_`. For custom tools, confirm an `ask` before running the tool, and never run or answer a `deny`.